**Combining an uploaded file and a Skill in new code**

A developer writing a new Claude API integration that points to an uploaded file and loads an Agent Skill could leave out both features' beta headers from August 19, 2026. File references in Messages API requests worked without one, and so did Skills passed in through `container`. The Skills API at `/v1/skills` exited beta that same day, and older code that still attached the Skills header behaved as before. The headers that became unnecessary were `skills-2025-10-02` for Skills and `files-api-2025-04-14` for files.